A production editor at a small research shop prints draft reports before they go out. She keeps finding figures that blur on paper, footnote-sized axis text nobody can read, and a pie that has been stretched into an oval. She wants a fixed bar for how every figure should look.

The initiating-coverage skill in Anthropic's anthropics/financial-services repository supplies one. Its Task 4 (Chart Generation) reference, which covers the 25-35 charts made for an equity research report, lists five visual-quality checks:

- Resolution of at least 300 DPI (dots per inch).
- A professional color scheme that stays consistent across all charts.
- Clear, legible text, with no font smaller than 9pt.
- A proper aspect ratio, so nothing is distorted.
- No pixelation or artifacts.

Her blurry prints fail the first and last checks, her tiny labels fail the 9pt floor, and the oval fails the aspect-ratio check.